A screenshot in a public tutorial exposed a Console Admin API key belonging to a knitting-pattern generator. The developer deleted the key as soon as he noticed and wrote "resolved" on the ticket. His colleague reopened it.

Her reason was the Claude Console setting **Allow API keys to perform sensitive actions**, which was on in their organization. It is an exception that lets API keys make Admin API requests otherwise sent with access tokens, and it applies equally to someone who finds a leaked key. That person could have called `POST /v1/organizations/invites` to invite themselves as an admin. Deleting the key wouldn't remove them from the organization.

So the cleanup includes reviewing who the admins are. An unknown one can be removed with `DELETE /v1/organizations/users/{user_id}`, using an access token from an admin's `ant` CLI sign-in. The setting, on the Security page, should go off once nothing needs it.